An angel investor reviewing a sales software pitch asks what would stop a rival from copying the product. Kareem of Clay offered his answer in "The Claude Code guide for startups," dated August 20, 2026: "I think the moat for any company right now is that it needs to be self-improving." A moat here means a lasting competitive advantage. He called Clay a "self-learning revenue engine" and explained the mechanism. The more a customer uses Clay, the more it knows who that customer's best customers are, what to say, and what has and hasn't worked, all of which changes over time. In his view the race is about whoever can get to distribution fastest, because helping each customer is what lets a company self-improve.